The Data retention page in the Claude Console (platform.claude.com/settings/privacy) is where a zero data retention organization on the Claude API turns on 30-day retention for a Workspace. An Admin, Owner, or Primary Owner follows these steps for a non-default Workspace:

1. Log in to the Claude Console.
2. Open the Data retention page.
3. Pick the Workspace from the dropdown menu at the top of the page.
4. Select "Standard data retention (30-day retention)" and click "Save."
5. Review and accept the terms in the confirmation dialog.

Retention turns on only after the terms are accepted.